Ingrid, a museum's IT coordinator and Owner of its Claude Team organization, needs a stray file purged from every version of an exhibit-label plugin. The plugin syncs from a repository that holds nothing else. She took its entry out of `marketplace.json`, yet nothing was deleted.

That is expected: when a synced plugin is the only one in its marketplace, removing its entry deletes nothing. Ingrid instead goes to **Marketplaces** in Claude's **Organization settings**, opens the marketplace's menu, and uses the delete option, such as **Delete source**. That option permanently deletes every plugin in the marketplace for every member, which here means just this one. She then connects the fixed repository and sets availability again. Enterprise follows the same route. If the file contained a password or key, changing it comes before any of these steps.